An automated test for a parking-permit assistant tells the agent to stop, then asserts on the very next line that the session is no longer working. It fails intermittently.

The assertion misreads how Claude Managed Agents (beta) handles a `user.interrupt` event. Sending one does not block: the call, `client.beta.sessions.events.send` in Python, returns as soon as the events are queued. The session stays `running` until the agent applies the interrupt.

During that gap, the interrupt's `processed_at` timestamp, which is set when an event finishes processing, is empty. The empty value is `null` in general, `None` in Python and Rust, `nil` in Ruby, `Optional.empty()` in Java, and `time.Time{}` in Go. The field itself is `processedAt` in Java and PHP and `ProcessedAt` in C# and Go. The test should wait for `processed_at` to be filled in before checking anything about the stop.